**Taking an agent's edits to a pull request**

Turning a code change into a pull request involves making a branch, committing the edits and pushing them to GitHub. An agent built with Claude Managed Agents (beta) can carry out those steps on its own, in a setup where the session mounts the repository as a `github_repository` resource. The component to connect for this is the GitHub MCP server, which you declare when creating the agent.